# Design note: per-user reporting through the Claude apps gateway

**Transport.** The Claude Code CLI exports metrics, logs and, when enabled, traces using OpenTelemetry Protocol (OTLP) over HTTP. It sends them to the Claude apps gateway, which passes them on verbatim to each destination in the `telemetry` section of `gateway.yaml`:

```yaml
telemetry:
  forward_to:
    - url: https://otel-collector.internal.example.com
      headers:
        Authorization: ${OTLP_TOKEN}
      metrics: true
      logs: false
      traces: false
```

We considered the alternative of naming the collector in a policy, which skips the relay and has sessions export straight to the collector. This design keeps the relay.

**Identity in terminal records.** After a developer signs in with `/login`, the CLI adds `user.id`, `user.email` and `user.groups` to each export, taking them from the gateway-issued JWT. Events from before sign-in have none of this identity, so per-user reports exclude them. These attributes reach only destinations we configure, never Anthropic.

**Join key.** Terminal `user.id` holds the `sub` claim from our identity provider. Claude Desktop and Cowork publish that same claim as `enduser.sub`, given Claude Code v2.1.274 or later on the gateway server. Reports join Desktop and Cowork `enduser.sub` to terminal `user.id`. They don't use the `user.id` found on Desktop and Cowork exports, since it is an anonymous identifier.

**Known gap.** Some users won't have `enduser.sub`. The gateway leaves it off for a subject longer than 255 characters once percent-encoded, and for one containing a space, anything outside printable ASCII, or one of `,` `;` `=` `\` `"` `%`. Those users' Desktop and Cowork records retain their remaining attributes, but the subject join can't find them.